**Which files does launch-your-agent generate?**

Anthropic's launch-your-agent skill, which runs in Claude Code and builds an agent on Claude Managed Agents, produces a folder called `my-agent/`. Six things go in it: the build sheet, the exact API payloads, a resumable launch script, an eval scaffold, an overview page and a file named NEXT-DIRECTIONS.md. That last file lays out v1/v2, the plan for everything bigger than the v0 that the skill scopes and launches. The folder accompanies the live managed agent that the skill sets up in your Console.